Naming rules for a Claude for Government plugin package require ASCII file and folder names and restrict names that begin with a dot. Only `.claude-plugin/` and a root-level `.mcp.json` may start with one. Repository files such as `.github/` and `.gitattributes` have to be left out by whoever builds the package. Three items need no cleanup, because the upload drops them for you: `.gitignore`, `.DS_Store` and Apple's `__MACOSX/` folders.